An edit that goes live the moment it is made would come too early when a wrong domain or ID is being corrected on a Claude Enterprise MCP tunnel. That is what Argo CD does while automated sync is on, so Argo CD users disable the feature before changing anything. One more preparation precedes the edit on these installs: the existing value is noted and then replaced with `false` for the setting `setup.skip`. On research preview tunnels, the whole correction requires release 3.0.0 or newer.